**Checking an external key config against a KMS**

Checking an external key config against the customer's key management service (KMS) is a dedicated operation in the Claude API, separate from the calls that create, list, get, update or delete such configs. The caller names the config by ID and sends a `POST` request:

```
POST /v1/organizations/external_keys/{external_key_id}/validate
```

The Claude API beta reference lists this check under the name Validate External Key.